SDK and API names can differ from one version to another, so a name used in a Zoom Meeting SDK Web integration may not be the current one. For that reason, current names should be validated against the official docs or the raw docs (the `raw-docs/` folders listed as in-repo references) before release. This caution comes from the Zoom plugin for Claude in anthropics/knowledge-work-plugins, in its Meeting SDK Web 5-Minute Preflight Runbook.